Being "direct" in a prompt to Claude is about how the request is structured. It has two rules: use instructions, not questions, and start with a direct action verb such as "Write," "Create," or "Generate." A direct prompt therefore tells Claude what to do instead of asking it something. Directness is paired with clarity as one of the two principles for a prompt's first line.